**Which `jwks` setting for a GitHub Actions federation issuer? And what breaks when GitHub rotates keys?**

Choose discovery mode. GitHub makes its OIDC discovery document and its JWKS (JSON Web Key Set, the keys behind its token signatures) publicly available, so the federation issuer that you register with Anthropic for Workload Identity Federation needs only a name, the issuer URL and the discovery type:

```json
{
  "name": "github-actions",
  "issuer_url": "https://token.actions.githubusercontent.com",
  "jwks": { "type": "discovery" }
}
```

Key rotation is handled on Anthropic's side: when GitHub rotates its keys, Anthropic refreshes them automatically. Use these values in the Claude Console's Connect workload wizard, or send them to the Admin API.